The appendix of the S&P Global earnings-preview-beta report template (anthropics/financial-services) labels a derived figure "S&P Capital IQ (calculated)" and shows its formula. Each input in the formula is hyperlinked to its own reference entry. Gross margin is gross profit divided by revenue:

```html
<span class="formula"><a href="#ref-3" class="data-ref">Gross Profit $XX.XB</a> / <a href="#ref-1" class="data-ref">Revenue $XX.XB</a> = XX.X%</span><br>
<span class="src-label">S&P Capital IQ</span> (calculated)
```

Revenue growth y/y is the difference between the two quarters' revenue divided by the comparison quarter's revenue.